If a person must approve consequential desktop actions that Claude requests through `computer_toolset_20260801`, the approval check belongs ahead of every `tool_use` block's execution. A single response may hold a click, typed text and further steps that together finish an entire multistep action in one turn. The feature behind this placement is the computer use batch action.